# Troubleshooting an AI-Drafted Diligence Statement

An AI diligence statement records what AI did on a project, what you did, and how you verified the result. When Claude or another AI tool writes the first draft for you, the next step is to review that draft for accuracy and refine it. A strong final version is specific about the use of AI, describes the human review, and makes clear who is accountable. The entries below cover drafts that fall short.

**The draft leaves out some of the tasks you described.**
This is a scope problem. Compare the draft with your original description and ask for the missing tasks to be added.

**The draft says only "AI contributed to this work."**
Wording this vague gives the reader no useful information. Name the actual tasks, such as drafting, research synthesis, data analysis, editing, or formatting.

**Your verification is mentioned but not described.**
Add the particulars. If a colleague also reviewed the output, say so. If you made corrections, state their exact nature, for instance that they concerned trial phase classifications and not the underlying data.

**Your own contribution is invisible.**
The statement needs a "what you changed" element. Note where you used your expertise to revise AI-generated content, add to it, or override it. Professional judgment shows most clearly in this part.

**The statement reads wrong for your profession.**
Tell the AI what your field expects and have it revise, so that the statement reflects those norms and expectations.

**The draft claims more than you did.**
If it says you "verified all citations," make sure that is true, and correct it otherwise.